`computer_toolset_20260801` replaces the computer use setup in code written for Claude Haiku 4.5 when that code moves to Claude Haiku 5.5. The requirement covers the Claude API and Google Cloud: on those platforms, computer use with Claude Haiku 5.5 needs this toolset. It is one of the breaking changes between the two Haiku versions, so a migration has to include the switch.